**Turning on live embedding and reranking in the MongoDB cookbook for Claude Managed Agents**

Live embedding and reranking are the only paths in Anthropic's MongoDB Atlas tutorial for Claude Managed Agents that depend on a provider key, so that key can be left unset by anyone who skips those two paths. Readers who want them can supply either `VOYAGE_API_KEY` or `MDB_ATLAS_API_KEY`. The tutorial is the notebook `CMA_with_mongodb_atlas.ipynb`, located in the `managed_agents` directory of the anthropics/claude-cookbooks repository on GitHub.